An outsourced bookkeeper is setting up a new client in TRES Finance. The balance check is finished, and a few assets show one amount on the blockchain and another in the books. He needs to find those differences and close them.

Step 4 of the `tres-onboarding` skill, part of the TRES Finance plugin for Claude Code, is Reconciliation. Here Claude invokes the `tres-recon-gaps` skill, which fetches the reconciliation gap data, displays it, and helps him resolve discrepancies between on-chain balances and book balances. The step follows balance validation in Step 3 and is meant to close any remaining gaps before cost basis is set up in Step 5.

For a client whose balances already agree, the step completes quickly. When `tres-recon-gaps` finds no gaps, the onboarding skill tells Claude to celebrate and move on.